**Mixed file types sitting on a laptop**

Marguerite, an office manager at an engineering consultancy, has been pasting text from audit files into a chat window one document at a time. The approach stalls when she reaches scanned contracts and the training spreadsheets, and she still has dozens of PDFs and Word files to go.

Claude Desktop removes the pasting, because Claude can work directly with local files there. Pointed at a folder, it can read everything inside, including PDFs, Word docs, spreadsheets and scans.

Marguerite starts a new Claude Cowork task in the Claude desktop app and gives Claude access to her audit folder. The scanned contracts and the spreadsheets can stay in the same folder as the policies. She adds her audit scope or control framework to the prompt so that Claude can categorize the documents against it.